After timing an idea against the current setup of a Claude API application, a developer may find a gap too small to separate from ordinary variation. Declaring a winner there would overstate the evidence, so the correct report is "can't tell". A broader search can likewise conclude that the application should stay as it is, reported as "no changes recommended". The claude-api skill's `/claude-api latency-optimize` workflow treats both phrases as valid findings under its ground rules.